**Q: I want Claude to build a quiz for our new hires, but it isn't a doc, a deck or a spreadsheet. Do I have to squeeze it into one of those? And must I always pick a type myself?**

No to both. An artifact is work that Claude builds and keeps open beside your conversation, and you can ask for one in two ways: name the kind you want, or describe the work and let Claude pick what fits the task.

When the work matches none of the standard kinds (document, slide deck, design, spreadsheet, whiteboard, dashboard, animation), Claude builds a custom artifact for it. A quiz and a planner both fall in that group. Describe the quiz you need for your new hires and Claude makes a custom artifact.